The method `messages/count_tokens` belongs to the Claude API and answers one question about a message that has not yet been sent: how many input tokens it holds. Its response carries a single total. Anthropic describes that total as an estimate, since in some cases the number of input tokens used when the message is actually created might be off from it by a small amount. The figure is a guide to a request's size, not a promise of the exact final number.